The Zoom Mail REST API, used for server-side email operations, expects emails that are RFC 2822 compliant and base64 encoded, according to the Zoom Mail reference (`zmail-sdk.md`) in the partner-built Zoom plugin for Claude. The reference's helper builds the From, To and Subject lines, adds a blank line and the body, and then encodes the result with `btoa`:

```javascript
function generateEmailMessage(from, to, subject, body) {
  const message = `From: ${from}\nTo: ${to}\nSubject: ${subject}\n\n${body}`;
  return btoa(message);  // Base64 encode
}
```